**Troubleshooting briefing: meeting chat in the Zoom Windows Meeting SDK**

The partner-built Zoom plugin, published in Anthropic's knowledge-work-plugins GitHub repository, includes a Windows chat example that lists common pitfalls and handles send errors. The checks below are arranged by symptom.

**The chat controller is unavailable.** The app must be in a meeting, meaning status `MEETING_STATUS_INMEETING`, before `IMeetingChatController` can be used.

**A send fails.** Inspect the `SDKError` that `SendChatMsgTo` returns. In the example, `g_chatController` points to the controller and `msgInfo` is the built message.

```cpp
SDKError err = g_chatController->SendChatMsgTo(msgInfo);
switch (err) {
    case SDKERR_SUCCESS:
        std::cout << "Message sent" << std::endl;
        break;
    case SDKERR_INVALID_PARAMETER:
        std::cerr << "Invalid message parameters" << std::endl;
        break;
    case SDKERR_NO_PERMISSION:
        std::cerr << "No permission to send chat" << std::endl;
        break;
    case SDKERR_WRONG_USAGE:
        std::cerr << "Chat not available (not in meeting?)" << std::endl;
        break;
    default:
        std::cerr << "Failed to send: " << err << std::endl;
}
```

The `SDKERR_WRONG_USAGE` message points back to the first check, since being outside a meeting is its suggested cause. The default branch prints whatever other code arrives.

**Formatting lands on the wrong text.** The start and end arguments of the style methods on `IChatMsgInfoBuilder`, the message builder, begin at 0 and are character positions. Byte offsets are the wrong unit.

**Unicode text is not handled properly.** The example recommends `wchar_t*` and `std::wstring` for proper Unicode support.

**A reply needs a thread ID.** Read it with `IChatMsgInfo::GetThreadID()` and set it on the reply through the builder's `SetThreadId(const zchar_t*)`.